**Onboarding memo: where our agents get their tokens**

Welcome to the team. You will notice that our agent definitions on Claude Managed Agents contain no user tokens, and this memo explains why.

We manage the product at the level of the `agent` resource and our users at the level of the `session` resource. Each user has a vault, which is a collection of credentials registered once and then referenced by ID. Vaults are a beta feature and use the `managed-agents-2026-04-01` header. The link between a user and a run is made when the session is created, as in this Python SDK call:

```python
session = client.beta.sessions.create(
    agent=agent.id,
    environment_id=environment.id,
    vault_ids=[vault.id],
    title="Alice's Slack digest",
)
```

`vault_ids` is a list. We usually pass a single ID, but it can carry more, and then position matters: among vaults that hold a matching credential, the first one is used.

Matching is by URL. An MCP credential is keyed by its `mcp_server_url`, and its token is injected when the agent connects to a server at that address. A failed match behaves differently from what newcomers expect. The platform still attempts the connection, only without authentication. A server that requires authentication then returns an error, while one that does not require it gives no such signal. If a user's run shows an authentication error, check that we passed the right vault and that it has a credential for that server's URL.

Our digest product is a multiagent session with a collector agent and a writer agent. We pass the vault once, and its credentials cover every thread. Whether an agent uses them depends on its own definition: the collector declares the Slack MCP server, so it authenticates with Alice's credential. Giving the writer the same access would mean declaring that server in the writer's definition too.